An agricultural software company has a contract with negotiated discounts and uses an agent to draft crop-rotation plans. An engineer capped each run at $40.00 and assumed that the discount would let the agent work longer before stopping. It paused exactly where an undiscounted account's run would have.

That is how a Claude Managed Agents session budget behaves. The cap is measured against list cost, meaning the session's consumption priced at public list rates, and list cost is not the contracted price. The session pauses once the list-price total reaches the cap, whatever the contract says, and the amount actually billed may be lower than that total.

The engineer should therefore pick `max_list_cost` in list-price terms. If a plan needs $55.00 of work at list rates, the amount is `"5500"`, since the value counts cents, even though the invoice may show less.